**Shared request builder that doesn't know which block comes last**

*I maintain a Go wrapper around the Claude API. Callers pass in arbitrary content, and I'd like to turn on prompt caching without writing logic to find the right block.*

Set the top-level `CacheControl` field on `MessageNewParams`. The Claude Go SDK offers it next to the per-block field, and the cache marker is then auto-placed on the last cacheable block of the request, so your wrapper doesn't pick a block by hand.

Callers who want to choose the position can still use the per-block form, for example `CacheControl` on the final `anthropic.TextBlockParam` in `System`, which caches tools and system prompt together. In both cases, verify hits through `resp.Usage.CacheCreationInputTokens` and `resp.Usage.CacheReadInputTokens`.